**Can a hook tell whether compaction was manual or automatic? Python Agent SDK.**

Yes. A `PreCompact` hook in the Python Agent SDK receives a `PreCompactHookInput`, and its `trigger` field says what triggered the compaction. The value is either `"manual"` or `"auto"`.

Two other fields are added on top of the common `BaseHookInput` fields. `hook_event_name` is always `"PreCompact"`, and `custom_instructions` holds the custom instructions for compaction. Its type is `str | None`, so handle the `None` case.

```python
from typing import Any
from claude_agent_sdk import HookContext


async def before_compact(
    input_data: dict[str, Any], tool_use_id: str | None, context: HookContext
) -> dict[str, Any]:
    print("Trigger:", input_data["trigger"])  # "manual" or "auto"
    if input_data["custom_instructions"] is not None:
        print(input_data["custom_instructions"])
    return {}
```